**Comparison: membership scopes for IM directory groups and shared spaces in Zoom Team Chat**

Zoom Team Chat's IM directory groups and shared spaces both have members, yet their OAuth scopes follow different patterns. The strings below come from the granular scopes reference in the Zoom plugin (`partner-built/zoom-plugin` in Anthropic's knowledge-work-plugins repository), which is drawn from Zoom's developer docs and maps API endpoints to scopes.

| Task | IM directory group | Shared space |
|---|---|---|
| Add members | `contact_group:write:member` | `team_chat:write:shared_space_members` |
| Remove | `contact_group:delete:member` | `team_chat:delete:shared_space_members` |
| List members | `contact_group:read:list_members` | `team_chat:read:list_shared_space_members` |
| Forms listed | `:admin` or `:master`, never unsuffixed | unsuffixed or `:admin` |

The prefix is the first difference: IM Groups endpoints use `contact_group:`, whereas shared spaces use `team_chat:`. The suffix is the second. The group entries in the table are stems that take `:admin` or `:master`, while the shared space entries are listed as they stand and also with `:admin`.

Shared spaces also have scopes for changing roles. Members become administrators through `team_chat:write:shared_space_administrators`, and administrators go back to being members through `team_chat:delete:shared_space_administrators`. Both have `:admin` variants.

Channels within a shared space show where the pattern breaks. Listing them uses `team_chat:read:list_shared_space_channels`, with or without `:admin`. Moving them uses `team_chat:update:shared_space_channels`, and no other Shared Spaces endpoint lacks an `:admin` variant.

Inviting a contact follows the shared space pattern rather than the group pattern. "Send new contact invitation" has the scopes `team_chat:write:contact_information:admin` and `team_chat:write:contact_information`.